The `@` symbol in Claude Code reaches beyond files and directories: it can also reference MCP resources. A resource reference goes directly in the prompt text, in the same place a file path would.

```text
Show me the data from @github:repos/owner/repo/issues
```

Here `@github:repos/owner/repo/issues` is the MCP resource being referenced.